**Which event names to learn first for Claude Code hooks**

Someone who wants Claude Code customizations tied to lifecycle events is looking for hooks. A practical starting point is the short list that Anthropic's Claude Code team picks out for power users. It has four entries, each written in this exact capitalization: `PermissionRequest`, `PostCompact`, `PostToolUse` and `Stop`.